To attach a workspace to a federation rule, or to see which workspaces a rule already has, a Claude API caller uses `/v1/organizations/federation_rules/{federation_rule_id}/workspaces`. Adding is a POST and listing is a GET. Either way, the credential must be an OAuth access token scoped `org:admin`, not an Admin API key. The beta organization reference titles these calls Add Federation Rule Workspace and List Federation Rule Workspaces.